**My understanding is that AdWhispr's brand-vs-brand compares two companies' advertising on things like how many ads they have and how long those last. Correct?**

That is correct, and those are two of four dimensions. In the AdWhispr Ads & Marketing Agent plugin, `brand-vs-brand` puts two brands' ad strategies side by side on ad volume, longevity, format mix, and the angles that each brand leans on. The plugin's Claude marketplace listing says to use it in cases such as when the user names two competitors or asks how two brands compare.